`prober.startToDiagnose` is the Zoom Probe SDK (`@zoom/probesdk`) method that runs a comprehensive network diagnostic on a `Prober` instance. It takes four arguments, in order: `jsUrl`, `wasmUrl`, a `config` object and a callback. Awaiting the call yields the final report. While the diagnostic is in progress, the callback is handed `stats` objects. The Zoom plugin in Anthropic's knowledge-work-plugins repository calls it this way, collecting the stats in an array:

```javascript
const statsHistory = [];

const report = await prober.startToDiagnose(jsUrl, wasmUrl, config, (stats) => {
  statsHistory.push(stats);
});
```